**Q: If I take AI Fluency for pK-12 Train the Trainer, do I still have to make my own slides and handouts?**

The Claude Academy course supplies them. AI Fluency for pK-12 Train the Trainer hands educators a ready-to-run workshop kit, which holds a slide deck, the facilitator guide that goes with the deck, and a learner workbook. The workbook contains grade-band exercises for the educators who attend your workshop. Together these materials are meant to be everything you need to run your own AI fluency workshop for pK–12 colleagues, and the course also shows you how to use them.